An online bookstore runs a recommendation assistant on Claude and is moving its registered Amazon S3 bucket to a new KMS key. The roles, which the team built itself, are updated, and so is the key policy. The developer now has to point the bucket at the key and wonders how to identify it and whether any key will do.

For customer-owned storage in Enterprise Frontier Safeguards, a beta feature of Claude Platform, the bucket's default encryption is set to the new key named by its key ARN. The replacement also has to meet the same requirements for the bucket's key that apply when you create the bucket and its KMS key with your own tooling.

Once default encryption names the new key's ARN, one step remains. The developer, who deleted the old External Storage registration at the start, registers the bucket again and activates it.